An Investigational New Drug (IND) safety report is how a sponsor notifies FDA and all participating investigators of potential serious risks, from clinical trials or any other source. Under 21 CFR 312.32(c)(1), quoted in the FDA clinical protocol template of Anthropic's clinical-trial-protocol skill, the notice is due "as soon as possible, but in no case later than 15 calendar days after the sponsor determines that the information qualifies for reporting".